**Seconds improved slightly but inside the noise. Keep or drop?**

Neither: in a measured latency search for a Claude API workload, that change gets a third status, "can't tell". The status covers two situations. The change's seconds may be within the noise, as yours are, or its quality may be within the noise of the bar, the quality level a result has to clear. A "can't tell" change stays in play where its point estimate is favorable, and your slight improvement qualifies. Staying in play earns it another measurement: at the combinations stage, where sets of changes are switched on together, it is added in turn to the set of kept changes that cost no quality or money. Record the status with a one-line reason.